**Signing in to a gateway through the OS identity broker**

In the standard setup, Claude Desktop users who sign in to an LLM gateway with their work account do so in their browser. An organization can route that sign-in through the OS identity broker instead, and should plan for it before registering the application with its identity provider. The broker isn't the route for GCC High or DoD Entra tenants, whose users stay on the system browser. The configuration key that can send sign-in through the broker is `inferenceGatewayOidcAuthFlow`.